On Monday morning, Grace discovers that her company's Zoom integration has stopped updating the sales dashboard. The developer who wrote it has left, and she does not know which part of the chain is at fault.

The Zoom Plugin, a Claude plugin in the anthropics/knowledge-work-plugins repository, has an entry skill for this situation. `skills/debug-zoom/SKILL.md` isolates the failing integration layer, which is the question Grace needs answered before she changes any code. Debugging broken Zoom integrations is one of the plugin's primary capabilities. With the Zoom Plugin installed or loaded in Claude Code, she can reach the skill through the slash workflow that the README lists for triage:

```
/debug-zoom
```